Python cannot report its own absence, so a broken python setup has to be reported by something else. A small shell script takes that role: it says in numbers when python is missing, too old, crashing or merely the Windows Store placeholder, and it switches to `python` or the `py` launcher if either works. That script is what launches the telemetry hooks of Code Modernization, the Claude Code plugin for legacy codebases.